**Telling Claude what to do next once my tool has finished**

*Beginner here. After my database tool runs, I need to say "sort these rows by date and draft a report." I was told not to bury that in the tool's output. So how does the Claude API let me say it?*

Send it in a `user` turn that comes after the `tool_result` block, the block that carries your tool's output back to Claude. The conversation then runs in this order:

1. The assistant message containing Claude's `tool_use` block.
2. Your `tool_result` block, containing only the rows.
3. Your instruction about sorting and drafting, in a `user` turn.

The separation matters because Claude is trained to treat instructions found inside tool results as potentially untrusted third-party content, and it may refuse them or ask the user for confirmation.